A journalist writing about medical software keeps hearing about one clinical vocabulary and wants a sentence on how widely it is used, with a clear attribution. The Claude marketplace listing for the SNOMED CT Terminology connector makes two claims that she can cite. It calls SNOMED CT "the world's most comprehensive clinical terminology," and it says the terminology is "used in electronic health records across more than 80 countries." Both statements are the listing's own description, so her article should credit them to it. She can also note that the connector is built and maintained by SNOMED International, the owners of SNOMED CT, and that it gives Claude direct access to the terminology.